A parser for cloud session transcripts has two roles and three block types to handle. Messages come from either `user` or `assistant`, and their blocks are `text`, `tool_use`, or `tool_result`. A text block looks like this:

```json
{
  "type": "text",
  "text": "Summarize the customer feedback in the attached spreadsheet.",
  "truncated": false
}
```

Alongside its blocks, every message has an `id`, a `created_at` timestamp, `sent_by_user_id`, and `content_unavailable`. In responses from the Compliance API's remote session messages endpoint (Claude Enterprise only), the speaker is given by `role` and the blocks are held in the `content` array.